Retention periods in Claude Desktop on 3P are configured separately for chats, tasks and Code sessions, using Limits keys that the Admin Console also supports. For chats the key is `chatSessionRetentionDays`, and for Code it is `codeSessionRetentionDays`. Deleting idle SSH and WSL Code sessions has its own key, `codeSessionRetentionIncludeSshAndWsl`. Tasks use `taskSessionRetentionDays`; an older configuration may show `coworkSessionRetentionDays`, which was that key's name prior to version 19.28495.0.